A game studio forces everyone to enter Claude and Claude Console through the company login. Its IT manager, Sofia, is about to remove the old login connection and wonders how people will get in once it's gone.

The settings that enforce this are "Require SSO for Claude" and "Require SSO for Console," where SSO means single sign-on through the organization's identity provider. When switching identity providers, Sofia turns off each of these settings that is on before she deletes the SSO connection. Otherwise, people can be blocked from signing in until the change takes effect.

With the requirements off, she clicks "Manage SSO" and deletes the connection. That action can't be undone and signs out everyone with an email address on the verified domains, but they can sign in via email link until she turns Require SSO back on.